A curriculum writer drafting a data-analysis worksheet wants to add a helper prompt before the second task and is unsure how to introduce it to students. Anthropic's `k12-lesson-differentiation` skill gives Claude a set layout for these scaffold prompts, the supports built into student pages. First comes a short, student-friendly subheading on its own line, such as *"Observe the data first"* or *"Check your thinking"*. The prompt follows below it as a normal paragraph. The skill rules out a long bold inline label like "**Before Task 2 — sensemaking check:** Complete this sentence…". For wording the subheading, the test is that it names what the student does, not the pedagogy behind the prompt.